**Adspirer Marketing Analytics: an overview**

Adspirer Marketing Analytics is a plugin in the Claude marketplace, built by Adspirer. It lets Claude produce marketing and advertising analytics by working through Adspirer's hosted Analytics MCP server, where MCP stands for Model Context Protocol. The link to that server is a connector included with the plugin, named Adspirer Analytics, which connects to `mcp.adspirer.com`.

The plugin is read-only. It reports on and diagnoses advertising data, and its marketplace listing states the limit in one sentence: "It never changes your accounts."

Five measures make up its core reporting: spend, clicks, conversions, CPA (cost per acquisition) and ROAS (return on ad spend). These are available across eight ad platforms:

- Google
- Meta
- TikTok
- LinkedIn
- Amazon
- Microsoft
- ChatGPT
- Walmart Ads

The figures can be seen in a blended cross-channel view, which brings the platforms together in one report. Beyond the ad platforms, the plugin also covers Google Analytics 4, Search Console and Tag Manager.

In the Claude marketplace, Adspirer Marketing Analytics appears under three categories: Marketing, APIs and Websites. Its developer tier is "Verified". The marketplace explains that Verified plugins come from developers whose identity Anthropic has verified, so the label is a statement about who the developer is.